To follow the main tutorial on summarization in the Claude Cookbooks, open the notebook `guide.ipynb`. Files used for examples and for testing are stored in `data/`, and scripts for evaluation are stored in `evaluation/`. All three belong to the `capabilities/summarization` directory, home of the "Summarization with Claude" guide in the anthropics/claude-cookbooks repository on GitHub.